The quarterly estimate example in the tax-season-organizer skill, from Anthropic's Small Business plugin, uses an assumed federal income tax bracket of 22%. It does not present that rate as settled. The summary reads "Assumed bracket: 22% (confirm with accountant — household income affects this)", and the assumptions list adds that the effective rate may differ. The user is therefore directed to have an accountant confirm the bracket.